Cleared turn-scoped system messages that are left in place keep a Claude Messages API conversation's earlier messages unchanged. These are `role: "system"` messages with `clear_at: "next_user_message"` that stopped reaching the model once a later user message arrived (beta header `mid-conversation-system-clear-at-2026-08-21`). Two benefits follow from the unchanged history. The prompt cache continues to match, and on models with preserved thinking, the thinking blocks that come later remain valid.